A landscaping contractor types a narrow question to Claude: did the spring email campaign pay off? He mentions only that one channel and says nothing about growth overall.

In Anthropic's Small Business plugin, the skill meant for this request is growth-pulse, whose description says to reach for it even when the owner names a single channel. It applies whenever an owner asks how marketing or sales is performing, whether a campaign paid off, where leads are coming from, why the pipeline is stalling, or which products are moving. Example phrases include "is my marketing working," "growth check," "how's the funnel," and "where should I put my money next month."

The plugin has a paired skill for the other half of the business. Growth-pulse is the growth-side twin of business-pulse, which covers the finance side. The contractor's campaign question belongs to growth-pulse, while a finance question would belong to business-pulse.